**Runtime paths and platforms in Claude for commerce: a reference table with reading notes**

Two separate choices determine where a commerce agent built from Anthropic's Claude for commerce blueprint runs. The first is the runtime path, meaning which of the three working implementations you adopt: the Messages API, the Claude Agent SDK, or Claude Managed Agents. The second is the platform that serves the model. The first choice limits the second.

| Runtime path | Runs against |
| --- | --- |
| Messages API | Claude API, Amazon Bedrock, Claude Models on Google Cloud (Google managed), Microsoft Foundry, or your own gateway |
| Claude Agent SDK | The same five options as the Messages API runtime |
| Claude Managed Agents | Claude API |

*Reading down the right column.* The Claude API appears in every row, so it is the one platform that all three paths share. A team that wants to try each path on a single platform would pick it.

*Reading the gateway entry.* Sending traffic through a gateway you operate belongs to the Messages API and Agent SDK rows.

*What the table omits.* It names platforms but gives no settings. The deployment guide in the repository shows where each path selects its platform and which model ID format is expected, so check it before changing platforms instead of assuming that one ID string carries over.

To see the code behind the table, clone the open-source repository at https://github.com/anthropics/commerce-agents. Both the shopping agent (for customers inside your app) and the merchant agent (for the people running the store) can be run locally. The blueprint is a reference implementation to fork and adapt, not a supported product or hosted service.